# Memo to network engineering: additions for the Claude Code pilot

Claude Code's required hosts must be allowlisted in proxy configuration and in firewall rules, and our lab network is restricted. The base sign-in and API hosts are already open. If a pilot user's first-run connectivity check points them to the network access requirements, it couldn't reach `api.anthropic.com` or `platform.claude.com`, so recheck those two first. The pilot adds three groups.

**Single sign-on (SSO)**

| Host | When it is used |
| - | - |
| `sso.claude.com` | Browser sign-in flow for SSO organizations; sign-ins can fail if blocked |
| `api.workos.com` | SSO sign-in, in the user's browser |
| `auth.workos.com` | Only if our identity provider's redirect URI or Assertion Consumer Service (ACS) URL for Claude is on this host |
| `setup.workos.com` | Pages for setting up or managing SSO or SCIM provisioning from claude.ai's organization settings |

**Chrome and artifacts.** The Claude in Chrome extension's WebSocket bridge needs `bridge.claudeusercontent.com`. The CLI reads artifact files from `*.frame.claudeusercontent.com` when Claude opens an artifact, which applies only to accounts with the Artifact tool available. Setting `"enableArtifact": false` or `CLAUDE_CODE_DISABLE_ARTIFACT=1` turns the tool off, and the host is then unnecessary.

**Gerrit lookup (optional).** Some pilot users work in Claude Desktop's Code tab on checkouts whose `origin` is a `googlesource.com` host. When such a session starts or resumes on a trusted checkout, Claude Code makes one anonymous query to that host's `-review` server (`*-review.googlesource.com`) for the open change matching HEAD's `Change-Id`. Other session types skip it, and no other Gerrit host is contacted. `CLAUDE_CODE_DISABLE_NONESSENTIAL_TRAFFIC` disables the lookup.